**A "use our template" checkbox nobody needs**

A theater's production app, running on `claude-sonnet-4-6`, already uses Anthropic's ready-made Excel capability for budgets. The developer is adding a home-written package for rehearsal call sheets and has sketched a checkbox that stage managers would tick to switch it on, assuming that only Anthropic's packages activate by themselves.

That assumption is wrong for Agent Skills, the packages of instructions, metadata and optional resources that extend Claude. Pre-built Agent Skills and custom Skills work the same way: once a Skill is available in the environment, Claude uses it automatically when it is relevant to the request. With the Messages API, making the call sheet Skill available means listing its `type` and `skill_id` in `container.skills` beside the Excel Skill, with the code execution tool included. The checkbox can be dropped.